For a museum guide on visionOS 27, a developer wants one caption per exhibit. The plan is to have Claude write the word END after the caption and have generation halt there.

That technique is a stop sequence, a string that ends generation when the model produces it. Claude for Foundation Models, Anthropic's beta Swift package for Apple's Foundation Models framework, offers no way to set one, since Apple's provider protocol has no representation for stop sequences.

Structured output is available and suits a caption well. Given an existing `LanguageModelSession`, the app marks a type `@Generable` and requests it:

```swift
@Generable
struct Caption {
  @Guide(description: "One-sentence exhibit caption") var text: String
}

let response = try await session.respond(to: "Caption the bronze helmet.", generating: Caption.self)
print(response.content.text)
```

The chosen model's capabilities must include structured output, as all compiled-in model constants do. Otherwise the package throws `LanguageModelError.unsupportedGenerationGuide`.